**What does the claude-for-legal privacy triage say GLBA covers?**

The use-case-triage skill in Anthropic's privacy-legal plugin lists GLBA / Reg P among the federal overlays, the sectoral federal regimes that Claude asks about first in its mandatory assessment check. As the skill describes it, GLBA / Reg P is in play when processing touches financial account data or "nonpublic personal information" (NPI) about consumers. It applies to financial institutions and their non-affiliated third parties. The skill says the regime imposes substantive restrictions on sharing NPI for marketing, and that those restrictions are separate from, and sit on top of, any exemption available under state privacy law.